# Questions and answers on deferred loading in Claude API tool search

Tool search is available on Claude 4.5 and later models. It works with `defer_loading`, a flag that holds a tool's definition out of Claude's context until a search discovers it.

**Is a deferred tool part of the system-prompt prefix?**
No. The API excludes it from the prefix. On discovery, the API adds a `tool_reference` block inline in the conversation and expands it to the full definition before passing it to Claude.

**What does a reference look like, and who expands it?**
It is a small object that names a discovered tool, found in the `tool_references` array of the search results:

```json
{ "type": "tool_reference", "tool_name": "get_weather" }
```

The API does the expansion on its own. You never handle it, provided the `tools` parameter holds every matching definition.

**Does deferring tools force the strict mode grammar to recompile?**
On Claude 5.5 and earlier models it does not. The grammar for strict mode on those models builds from the full list of tools, so using `defer_loading` alongside strict mode triggers no recompilation.

**Where does the flag go for computer use and browser use?**
The toolsets `computer_toolset_20260801` and `browser_toolset_20260801` are entries that group member tools. They accept `defer_loading` per member, within the entry's `configs` object. Placing it on the entry itself gets the request rejected.

**Can members of one toolset have different settings?**
They cannot. Deferral and expansion apply to the toolset as a unit, so the flag has to resolve identically for every enabled member.

**What loads when a search finds such a toolset?**
Every enabled member loads at the same time.